A channel-name prefix in Claude Tag on-call (Team and Enterprise plans) makes Claude join matching Slack channels automatically. With a prefix like `incident-` set, Claude joins a public channel when it's created with a matching name or renamed to one. A channel opened in the middle of an incident therefore gets Claude without anyone adding it. The prefix has two exclusions: it never adds Claude to a private channel, and it never adds Claude to a channel shared with another organization.